**Running the install command a second time**

A frontend developer added a plugin to Claude Code some weeks ago. A teammate says there might be a newer release. Not remembering how updates work, he simply repeats the command that he used to install it and hopes it tells him something useful.

Since Claude Code 2.1.277, it does. When `claude plugin install` is run on an already-installed plugin, it says when the marketplace offers a newer version. It also names the command for updating:

```bash
claude plugin update
```

So the repeated install gives him two pieces of information: that the marketplace has a newer version than the one he holds, and that `claude plugin update` is the command to use. He then runs the update command for that plugin himself.